A cloud architect's developers reach Claude's coding tool in several ways: some from their terminals, some in a browser, and some through the company's cloud providers. In August 2026 she set out to learn which of those sessions her security team could retrieve through Anthropic's newly announced beta.

Only some of them qualified. The beta announced on August 11, 2026 extended Claude's Compliance API, the interface for pulling session content and metadata, to Claude Cowork and to Claude Code in the CLI and desktop app. Anthropic stated that this beta did not include:

- Claude Code on the web
- Claude Code accessed through the Claude Platform
- sessions run on Amazon Bedrock, Google Cloud's Vertex AI, or Microsoft Foundry

Her browser users fell outside that beta, as did any session run on one of those three cloud services.